**In the claude-for-legal post-closing tracker, "day_1" items are due on the closing date itself, yes?**

No, the `day_1` phase has a target date seven days after close. The integration-management skill, in the corporate-legal plugin of Anthropic's anthropics/claude-for-legal repository, splits the post-closing workplan into four phases, each dated from the deal's close date. The other three match their names: 30, 90 and 180 days after close. In `integration-tracker.yaml` the structure looks like this:

```yaml
workplan:
  day_1:
    target_date: "[close_date + 7 days]"
    items: []
  day_30:
    target_date: "[close_date + 30 days]"
    items: []
  day_90:
    target_date: "[close_date + 90 days]"
    items: []
  day_180:
    target_date: "[close_date + 180 days]"
    items: []
```

Individual workplan items also have their own `deadline` field, which may be a date or null.